`resource_details.type`, `resource_details.id`, and `resource_details.parent` describe the content behind an `anthropic_access` activity, the Access Transparency event on the Compliance API Activity Feed. The enum `type` currently has one value, `message`, and is extensible for future resource types. The `id` is a string or null identifying the content accessed. The `parent` is meant for an enclosing resource, such as the conversation ID containing a message, but is currently `null` or omitted until resources with parents are supported.

```json
{ "resource_details": { "type": "message", "id": "msg_1234ABCD" } }
```